On `claude plugin marketplace add`, `claude plugin marketplace remove` and `claude plugin marketplace update`, the Claude Code `--json` flag prints one JSON object on the last line of stdout. The object has `command`, `outcome` and `message`, and `command` is `marketplace-add`, `marketplace-remove` or `marketplace-update`. Two more fields appear only when they apply: `marketplace`, the name of the marketplace acted on, and `failureCode`, a code for the failure such as `invalid_source`. With the reserved name `anthropic-plugin-directory` as the argument, `add` and `remove` can print no result line, so check the exit code for that name.